# Postmortem: a Claude model trial that had to be thrown out

**Summary.** A team trialed Claude Opus 5.5 on the Claude Messages API as a replacement for Claude Opus 5 and for an older service running a Claude model from before version 4.7. The results were discarded because of four mistakes in the method.

**Mistake 1: only the model ID changed.** Changing the ID alone can produce errors, which is why each new model's migration guide has to be worked through. Nobody had checked whether the new model carries data retention requirements, and nobody had audited the prompts against it.

**Mistake 2: "default effort" was treated as one setting.** Effort is the parameter that governs how much thinking, tool calling and self-verification a model does, and its Messages API default depends on the model. Claude Opus 5 defaults to `high`, while Claude Opus 5.5 defaults to `medium`. Claude Sonnet 5.5 and Claude Fable 5.2 default to `high`. Matching the level names would not have settled the matter, since the amount of thinking at a given level can also differ between models. The upgrade needed its own effort sweep.

**Mistake 3: effort was switched inside one session.** An engineer raised top-level effort halfway through a conversation to compare levels. That change invalidates the prompt cache, so the costs recorded afterward were distorted.

**Mistake 4: the older service was compared per token.** Identical text takes about 30% more tokens on Claude 4.7 and later models. A per-token view therefore makes the newer model look more expensive by construction.

**Corrective actions.**

1. Complete the retention check, migration guide and prompt audit first.
2. Run every effort level in a separate session.
3. Report each model's score and cost per completed task beside the current model's before anyone approves a switch.